One thinking-off request can succeed on one Claude model and fail with a 400 error on another. At `high` effort or below, with the effort level held steady through the conversation, Claude Haiku 5.5 and Claude Opus 5 take it. Raise effort to `xhigh` or `max`, or switch levels on a single message, and both models return the error. Claude Sonnet 5.6 and Claude Opus 5.5 have no effort level at which it works. The Claude API setting behind all of these outcomes is `thinking: {"type": "disabled"}`.